A senior associate facing a filing deadline objects that she has no time for a setup interview and just wants a brief drafted.

The `/cold-start-interview` skill of Anthropic's litigation-legal plugin (claude-for-legal repository) gives Claude an explanation to offer when a user pushes back on the time cost. Every matter intake, portfolio status and brief draft reads from the configuration the interview writes. A generic configuration gives generic output: a default risk matrix, a default citation style, a generic privilege-log format. Supplying actual severity bands, settlement authority ladder and brief structure makes the difference between "a litigation AI tool" and "a tool that triages and drafts the way you do."

The skill calls two inputs especially load-bearing: the pivot fact, asked of firm-side users alongside case theory, and the seed documents, exemplars such as a brief in house style. Both apply to a firm associate like her.